**Q: Can I turn Claude API citations into footnotes like [1], [2]? And do I need separate code for PDFs and plain text?**

Yes to footnotes, and one helper covers both. Citations arrive as structured data on the response's text blocks. The Claude Cookbook's Python helper, used for both plain text and PDF responses, appends a numbered marker after each cited block and lists every unique `cited_text` with its `document_title` below the answer. A shortened version:

```python
def visualize_citations(response):
    numbers, notes, out = {}, [], ""
    for content in response.content:
        if content.type == "text":
            text = content.text
            if hasattr(content, "citations") and content.citations:
                for citation in content.citations:
                    cited = " ".join(citation.cited_text.split())
                    key = f"{citation.document_title}:{cited}"
                    if key not in numbers:
                        numbers[key] = len(numbers) + 1
                        notes.append(
                            f'[{numbers[key]}] "{cited}" found in "{citation.document_title}"'
                        )
                    text += f" [{numbers[key]}]"
            out += text
    return out + "\n\n" + "\n".join(notes)
```

A passage cited twice reuses its number.